**Lab notebook: one afternoon tracing unattributed Claude API traffic**

An illustrative log; the numbers are made up. The service sends each end customer's user profile ID (`uprof_…`) so that Anthropic can attribute requests, and the aim is to learn how many arrive without it.

**13:10.** Requested a usage report from the usage endpoint. This method works on the Claude API, which we use, and on Claude Models on Google Cloud (Anthropic managed). The Usage and Cost Analytics API is in beta, so I looked up its beta header and credentials first. Settings: `group_by[]=user_profile_id`, `limit=1000`, `time_bucket_width` left unset, range of one recent day.

**13:25.** Nearly computed a ratio from the first page. The comparison needs the complete report, so I paged to the end.

**13:40.** Every profile with usage has its own row. A further row with `user_profile_id` of `null` collects usage that named no profile. Its `requests` value is 600 out of 12,000 across all rows, or 5%.

**14:05.** Opened several requests at platform.claude.com/messages/logs in the Claude Console. Chat requests show an ID under **User profile**, and summarizer requests show none. The page can't speak for our nightly batch: it lists only Messages API requests from the last 30 days, without batch, Claude Code, Claude Agent SDK or Claude Managed Agents requests.

**14:30.** Ran the paired test on both paths, sending the same request with `not-a-profile` and then with a real ID. Chat path: `400`, then success, so the API reads the ID there. Summarizer path: the malformed ID succeeded, so the API isn't reading an ID on it.

**15:00.** Filed a fix for the summarizer. Asked our Anthropic account team what share of our end-customer requests carry a user profile ID, as an independent figure.